**I thought listeners in Anthropic's email-agent demo could only label and archive mail. Is there really no way to send myself an alert from one?**

There is a way. Alongside the email operations and `callAgent()`, the `ListenerContext` interface in the email-agent demo (`anthropics/claude-agent-sdk-demos`) has a notification method. `ListenerContext` is the `context` object handed to each TypeScript listener's handler, and the method is declared as:

```typescript
notify(message: string, options?: NotifyOptions): Promise<void>
```

The `message` string is required, while the second argument, of type `NotifyOptions`, can be omitted. It returns `Promise<void>`, so a minimal call inside a handler looks like this:

```typescript
await context.notify("New finance email received");
```